The server certificate of an MCP tunnel marked "This is a beta tunnel" in Claude Enterprise expires after 90 days. Such a tunnel has to keep working until a new tunnel replaces it, so its certificate renewal needs to stay active. Confirm that renewal runs on whichever platform hosts the old install, Helm or Docker Compose.